**Lots of lines over threshold, limited time. Which first, per the variance-analysis skill in Anthropic's finance plugin?**

Start with the largest absolute dollar variance, since it has the biggest P&L impact. When multiple variances exceed their materiality thresholds, the skill ranks the largest percentage variance second, because it may indicate a process issue or an error. Third is unexpected direction, meaning a variance opposite to the trend or expectation. A new variance, where an item was on track and is now off, ranks fourth. Fifth is a cumulative or trending variance that grows each period. The skill assists with this workflow without giving financial advice, and it says qualified financial professionals should review analyses before reporting.